**STOP in use-case-triage**

STOP is one of the four classifications of the `use-case-triage` skill, which belongs to the Privacy Counsel plugin (`privacy-legal`) in Anthropic's anthropics/claude-for-legal repository. The skill assigns it when a processing activity conflicts with the privacy policy or has no lawful basis as described. A STOP result means that the activity needs redesign before proceeding.